# Retrospective: the pull-request bot that went quiet

A team ran an automated reviewer, a harness that sends each pull request to a model and posts the bugs it reports. The prompt had been tuned for an earlier model and included the lines "be conservative" and "don't nitpick." After the switch to Claude Sonnet 5, the team's benchmark showed lower recall, meaning the bot reported a smaller share of the known bugs.

**What the traces showed.** Claude Sonnet 5 investigated each change as deeply as before. Fewer of those investigations became posted findings, and the missing ones were mostly lower-severity bugs. Precision, the share of posted findings that were real, had risen.

**Cause.** Claude Sonnet 5 might follow restrictive wording like the two lines above, or "only report high-severity issues," more faithfully than earlier models did. It can identify a bug, judge it below the stated bar, and say nothing. A drop like this is likely an effect of the harness and not a loss of capability. Measured recall can fall even though the model's underlying ability to find bugs has improved.

**Change made.** The restrictive lines were replaced with the opening of Anthropic's recommended wording:

```text
Report every issue you find, including ones you are uncertain about or consider low-severity. Do not filter for importance or confidence at this stage - a separate verification step will do that.
```

The new prompt also had the model label each finding with its confidence level and an estimated severity. A downstream filter could then rank the findings, and the model no longer discarded them on its own.

**Validation.** The team iterated on the wording against a subset of its test cases and kept a revision only when recall or F1 score, which combines precision and recall, showed a gain.